**Looking at one function in a long file**

When only a section of a file matters, Claude does not have to request the whole text. A `view` call from the Claude Messages API text editor tool (`str_replace_based_edit_tool`) can carry a pair of line numbers. Counting is 1-indexed, so `[1, 14]` runs from the opening line to line 14. Putting -1 in the second position means "through the end of the file". Directory listings are not covered, because the setting applies to files alone. The optional array is named `view_range`.